**SessionStart**

SessionStart is a Claude Code hook event that fires at the start of a session. A hook is deterministic code that runs at a fixed point in the agentic loop, and a hook on SessionStart primes the environment. The event can be narrowed: to have the hook run only on fresh starts, use the `startup` source.